`details` is the object inside `error` that holds `error_code` and `slack_channel_id` in a channel setup error from the Claude Tag API (beta, Claude Enterprise organizations only). Beside it, `error` has `type` and `message`. The top level has `type`, `error` and `request_id`:

```json
{
  "type": "error",
  "error": {
    "type": "invalid_request_error",
    "message": "settings.model: must be a model the organization is offered",
    "details": {
      "error_code": "slack_channel_set_up_settings_refused",
      "slack_channel_id": "slch_011CZkZmRt4vNq8sHbYw2KdX"
    }
  },
  "request_id": "req_018EeWyXxfu5pfWkrYcMdjWG"
}
```